To learn whether the API discarded Claude Fable 5.2 or Claude Mythos 5.2 reasoning because it came from another, unlinked account, a developer can't rely on an error, since the request succeeds. The report is in `input_transformations` in the response, where every thinking block dropped for this cause appears with `reason: "organization_binding_mismatch"`. Getting that list takes the `thinking-binding-controls-2026-08-01` beta header, on the Claude API or Claude Models on Google Cloud (Google managed).